**The "I have nothing" path in the AI Governance plugin's setup**

In Anthropic's claude-for-legal repository, the `cold-start-interview` skill of the `ai-governance-legal` plugin reads seed documents such as an AI policy, a prior impact assessment and vendor AI agreements. It also has an "I have nothing" path for teams without documents, and it tells Claude not to skip it. The skill's reasoning is that some of the best-run teams haven't documented anything yet and the interview still has value. In that case the practice profile, the config file that the plugin's other skills read, must show which sections come from stated positions and which from reviewed documents.